**Q: Could someone paste a curl command for getting a Claude API service account? And do I just drop my admin key into it?**

Here is the pattern for the Get Service Account endpoint, one of the beta organization endpoints:

```bash
curl https://api.anthropic.com/v1/organizations/service_accounts/$SERVICE_ACCOUNT_ID \
    -H 'anthropic-version: 2026-10-21' \
    -H "Authorization: Bearer $ANTHROPIC_API_KEY"
```

Set `SERVICE_ACCOUNT_ID` to the account's ID, which starts with `svac_`. Don't let the variable name `ANTHROPIC_API_KEY` mislead you: the bearer value must be an OAuth access token with the `org:admin` scope, and an Admin API key is not accepted. Such a token comes from `ant auth login --scope org:admin` or from a workload identity federation rule.